**Which credential connects a customer's storage**

Having onboarded a customer, you may already hold a credential for onboarding calls, but it is not the one to use when connecting that customer's bucket. The bucket calls take the credential for customer-owned storage requests, whether the bucket is in Amazon S3 or Google Cloud Storage. The calls themselves, such as `POST /v1/organizations/external_storage`, are the Admin API steps for customer-owned storage, reused for a customer's bucket in Enterprise Frontier Safeguards (EFS) on Claude Platform.